**Comparing the tool families of the Rootly MCP server**

The Rootly MCP server lets AI agents query and manage data in Rootly, an incident management platform, by way of the Rootly API. That data spans incidents, alerts, on-call schedules and overrides, teams, services, workflows, retrospectives and reliability metrics. The server's Claude marketplace listing shows 24 tool names, which can be sorted by the subject each name refers to.

| Family | Count | Listed tools |
|---|---|---|
| Alerts | 8 | `attach_alert`, `create_alert`, `create_alert_event`, `create_alert_group`, `create_alert_route`, `create_alert_routing_rule`, `create_alert_urgency`, `create_alerts_source` |
| Escalation | 4 | `create_escalation_policy`, `create_escalation_level`, `create_escalation_level_paths`, `create_escalation_path` |
| Responders and incidents | 2 | `check_responder_availability`, `collect_incidents` |
| Catalogs, forms and configuration | 10 | `create_catalog`, `create_catalog_entity`, `create_cause`, `create_custom_field`, `create_custom_form`, `create_dashboard`, `create_environment`, `create_form_field`, `create_form_field_option`, `create_form_set` |

The catalog, form and configuration family is the largest of the four, and the alert family comes second. Of the 24 names, 21 start with `create_`. The three exceptions are `attach_alert`, `check_responder_availability` and `collect_incidents`.

Several names are easy to confuse. The tool `create_alerts_source` uses the plural "alerts", whereas the other seven alert tools use the singular. Among the escalation tools, `create_escalation_level_paths` ends in the plural "paths" and is separate from both `create_escalation_path` and `create_escalation_level`. The names `create_custom_field` and `create_form_field` also refer to two distinct tools.